Call-center agents earn $400 for perfect attendance, and the operations director wonders whether that extra money changes their overtime pay.

It does, says the wage-hour-qa skill in the employment-legal plugin of Anthropic's claude-for-legal repository. Non-discretionary bonuses are in the FLSA regular rate, the per-hour figure on which overtime is computed. Citing 29 U.S.C. §207(e)(3) and 29 C.F.R. §778.211, the skill lists productivity bonuses, attendance bonuses, commissions, shift differentials, contest awards, and most "bonuses" a reasonable employee would expect as a matter of course.

The method is one division: the bonus divided by the total hours worked in the bonus period gives the per-hour increase to the regular rate. An agent who worked 200 hours in that period sees the rate rise by $400 ÷ 200, or $2 per hour.